**Q: When I run a sentence through an embedding model for my RAG pipeline with Claude, what comes out? One relevance score?**

You get a long list of numbers, and that list is the embedding. You feed text into an embedding model, and the model outputs numbers that represent different qualities or features of that text. According to the Claude Academy course on Claude with Google Cloud's Vertex AI, each number ranges from -1 to +1. Every input gets its own list, whether it is a document chunk, a user's question or a short sentence like "That movie wasn't great". Relevance comes later in a RAG (retrieval-augmented generation) pipeline, when embeddings are compared mathematically to determine how similar two pieces of text are.